**Where it applies** is the area of a Claude Tag bundle's page that sets which workspaces and channels get the bundle. For an Atlassian gateway bundle, which holds the custom connector for a token with scopes, click **Add place**, choose a workspace or channel under **Where**, and click **Add**. Finish with **Save changes**, which saves the places. Until places are added, the new bundle applies nowhere.